After a long Claude Code conversation about a database migration, Tomás wants to try a riskier approach. He needs all the earlier discussion as a starting point, but he would like the experiment to live under its own session ID rather than the original one.

Adding `--fork-session` when resuming gives him that. Resuming without it reuses the original session ID; with the flag, Claude Code creates a new ID instead. It goes together with `--resume`, which picks a session by ID or name, or with `--continue`, which loads the most recent conversation in the current directory:

```bash
claude --resume abc123 --fork-session
```

If the migration talk was his latest conversation in that folder, `claude --continue --fork-session` saves him from looking up the ID.